**How does Anthropic decide that my SPIFFE token is genuine?**

*Our workloads get JWT-SVIDs, and we want to use them with the Claude API. What actually gets checked on Anthropic's side?*

Under Workload Identity Federation (WIF), Anthropic looks at the `iss` claim of the JWT-SVID, the signed JSON Web Token that carries a workload's SPIFFE identity. It matches that claim against a federation issuer you have registered. It then retrieves the JSON Web Key Set (JWKS), the issuer's signing keys, by way of that issuer's OIDC discovery document. This describes `discovery` mode; in `inline` mode you register the JWKS directly. Since the JWT-SVID spec does not mandate `iss`, configure your SPIFFE implementation to populate it. In SPIRE, that is the `jwt_issuer` server setting.